**Picking up yesterday's refactor**

Lukas stopped halfway through a refactor last night and closed his terminal. He keeps a text file of notes that he pastes into Claude Code each morning to explain the task all over again.

The notes file is unnecessary for this, because Claude Code saves every conversation locally. From the project folder he runs:

```bash
claude --continue
```

This resumes the most recent session in the current directory, so a task can stretch over several sittings without Lukas re-explaining the context.

The directory matters. If he runs the command in a place that has no session yet, `claude --continue` prints `No conversation found to continue` and exits. On seeing that message, Lukas should check that he is in the folder where he worked the night before.